**Merge into existing vs. Keep separate: what's the difference?**

These are the two choices that Claude Desktop on third-party (3P) gives you when an imported project shares its name with a project you already have.

**Merge into existing** leaves you with one project. The imported chats and sessions move into your existing project, and the duplicate is removed.

**Keep separate** leaves you with two. The imported project keeps a numbered name, for example **Northwind (1)**, and your existing project stays in place too. After you choose **Keep separate**, Claude Desktop stops offering to merge that imported project.